**Verifying a domain: Activity Feed coverage and an SSO caveat**

Verifying a domain became the way to extend Compliance API Activity Feed coverage after November 13, 2026. From that date, the feed recorded account activities, such as sign-outs and account deletions, only for members whose email domain the parent organization has verified. To have those activities recorded for members on any other domain, the organization had to verify that domain as well. The step carries a warning: verifying a domain can affect SSO.